**Code review: values file for a cma-sandboxes install**

The pull request adds this `my-values.yaml` excerpt for the `cma-sandboxes` Helm chart from anthropics/anthropic-cli, and asks where the environment key should go.

```yaml
environment:
  secretName: <environment-secret>
tls:
  secretName: <dispatcher-tls-secret>
  caConfigMap: <ca-configmap>
image:
  dispatcherDigest: <digest>
```

**On the environment key.** It has no place in this file. None of the chart's values carries the environment key or a private key. The three entries above only name objects: the environment Secret, the dispatcher's TLS Secret and the CA ConfigMap. The chart does not create them, so please confirm that all three exist in the target namespace before the install runs.

**On the images.** The chart uses two images, and this file pins one of them. If the aim is to pin by digest, add `image.sandboxDigest` beside `image.dispatcherDigest`. Leaving out `image.registry` and `image.tag` is fine, since the images then come from `us-docker.pkg.dev/anthropic-public-registry/sandboxes` at the chart's own version.

**On key names.** I checked the spelling against the chart's `values.yaml`, which documents every setting. A typo would also be caught mechanically, because `values.schema.json` refuses a misspelled key.

**Before merging.** Please render the chart from its OCI registry and attach the output:

```sh
helm template cma oci://us-docker.pkg.dev/anthropic-public-registry/sandboxes/charts/cma-sandboxes --version <version> --namespace cma -f my-values.yaml
```

Replacing `template` with `install` and keeping the other arguments performs the installation.